Room has to be made first when a Claude organization's IP allowlist sits at 1,000 ranges and you want to add replacements before retiring the old entries. Clear out ranges that nothing uses, or fold several of them into one broader range, and then add the new ones through the Admin API (beta). Skipping this step means the write would push the list beyond its size limit, and the API refuses it with status 400 and the code `ip_allowlist_too_many_ranges`.